**Q: Some early requests to our EFS workspace have no Transcript. Will switching on the Compliance API now fill them in?**

Don't count on it. With Enterprise Frontier Safeguards (EFS, beta) on Claude Models on Google Cloud (Anthropic managed), a request sent while the Compliance API is off might not have a Transcript, and that can stay true even after you turn the API on.

The safe order is to verify first and send traffic second. Open the Compliance page in the Claude Console at platform.claude.com/data-controls/compliance and look at the **Compliance API** toggle. If you're midway through configuring the workspace on the Data retention page, use another browser tab so that you stay on that page. Confirm that the toggle is on before any request goes out, and keep it on.